The Zoom plugin's OAuth guide gives a practical recommendation for choosing among three development redirect options for Zoom MCP. Plain `localhost` suits a developer who needs only a one-off authorization code and is fine copying it manually. `ngrok` is for building a real integration or for anyone who expects to repeat the flow. `webhook.site` should be used only for quick one-off testing when no callback handler exists yet.